If your Claude deployment sits on Microsoft Foundry (hosted on Azure) and the task involves acting on live webpages, select the model first. Claude Haiku 5.5 qualifies, as do Claude Sonnet 5, Claude Sonnet 5.5, and Claude Sonnet 5.6, along with Claude Opus 4.8, Claude Opus 5, and Claude Opus 5.5. Any of these can receive a Messages API request that declares the browser use tool, the client toolset whose calls your application runs in its own browser.